**What does `schema_enforcement_failed` mean, and should my Claude tool loop try again?**

This `stop_reason` value from the Claude API says that the output never matched the schema. In a streaming beta tool runner loop in TypeScript (`client.beta.messages.toolRunner` from `@anthropic-ai/sdk`), stop on it and don't retry. Compare it with the field cast to `string`:

```typescript
class TruncatedToolInput extends Error {}

// inside the loop over the runner
const message = await messageStream.finalMessage();
if ((message.stop_reason as string) === "schema_enforcement_failed") {
  throw new TruncatedToolInput("output never matched the schema");
}
```

`TruncatedToolInput` is your own error class, not part of the SDK. If a surrounding catch block re-issues turns after dropped connections or unparseable JSON, make it rethrow this class.